To discover and prioritize drug targets, Anthropic's Bio-Research plugin includes an Open Targets MCP server; UniProt and STRING are offered as alternative choices rather than included servers. Whichever of them a user connects fills the Drug targets category, which the plugin's files in the anthropics/knowledge-work-plugins repository call by the placeholder `~~drug targets`.